**Old Vertex SDK pin: when did beta messages, token counting and thinking arrive?**

I've been handed a legacy TypeScript app pinned to 0.4.0 of Anthropic's Vertex package. I need to know how far behind it is on those three things.

**Answer:** All three came after your pin, in consecutive minor versions of the Anthropic TypeScript Vertex SDK:

- Version 0.5.0 (2024-10-22) added `beta.messages.create()`.
- Version 0.6.0 (2024-12-17) added support for token counting.
- Version 0.7.0 (2025-02-24) added claude-3.7 along with support for thinking.

Version 0.7.0 is therefore the first to include the full set. The notes for 0.11.0 (2025-05-09) listed the same features again, but the earlier versions above are where each first appeared.